**Comparing prompt caching prices for three Claude models at the beta announcement**

Prompt caching lets developers reuse context between API calls to Claude. Anthropic's article "Prompt caching with Claude" introduced it in public beta on the Anthropic API for Claude 3.5 Sonnet, Claude 3 Opus and Claude 3 Haiku, and listed prices for each. A cache write means storing content in the cache, and a cache read means using content already stored. Prices are per MTok, or million tokens.

| Model | Input | Cache write | Cache read | Output |
|---|---|---|---|---|
| Claude 3.5 Sonnet | $3 | $3.75 | $0.30 | $15 |
| Claude 3 Opus | $15 | $18.75 | $1.50 | $75 |
| Claude 3 Haiku | $0.25 | $0.30 | $0.03 | $1.25 |

All three models had a 200K context window. Anthropic described Claude 3.5 Sonnet at the time as its most intelligent model to date.

Two quantities determine what cached prompts cost: how many input tokens are cached and how frequently that content is used. For these three models, Anthropic said that writing to the cache cost 25% more than the base input token price and that using cached content cost 10% of it. The Sonnet and Opus rows match those percentages exactly. Haiku's listed $0.30 and $0.03 are close to them but not exact.

The 10% figure belongs to that announcement and those models. Cache read pricing differs by model, so it does not hold for every Claude model.